**Claude Code v2.1.352 and git 2.31**

These are the minimum versions for self-hosted runners behind the Claude Code self-hosted Agent Proxy, which is in public beta. The Claude Code minimum of v2.1.352 also applies to the `claude` used in wrapper scripts and lifecycle hooks. A `claude` without Agent Proxy support ignores the proxy's address in its environment variables and reports no error, so its sessions can connect directly. Runners that use Anthropic-managed git should also check that feature's own requirements.